**`MCP_CATALOG_PATH` (MCP Inspector)**

`MCP_CATALOG_PATH` is the fallback for `--catalog`, the path of the MCP Inspector's writable server list. The web, CLI and TUI clients read it, as does the experimental `mcpdo` connection client, and all of them ignore it when `--config` is given. The CLI honors the variable only when there is no ad-hoc target (a server named directly by command or URL), so one-off runs still work in a shell that exports it. The web client and TUI apply it regardless and reject it alongside an ad-hoc target.